**Q: I'm new to MCP. How does a client find out that a server supports some optional add-on, and vice versa?**

Those add-ons are called extensions, and each side of a Model Context Protocol connection announces the ones it supports. Clients and servers both have a capability declaration, and inside it an `extensions` field. Its keys are extension identifiers in the form `{vendor-prefix}/{extension-name}`, and each value is that extension's settings object. A server's declaration can look like this:

```json
"capabilities": {
  "tools": {},
  "extensions": {
    "io.modelcontextprotocol/ui": {}
  }
}
```

The declaration's location depends on the protocol version. From `2026-07-28`, clients put theirs in each request's `_meta` and servers in the `server/discover` response. On `2025-11-25` and earlier, both travel in the `initialize` handshake. Extensions are always disabled by default and need explicit developer opt-in.